**Diagrams in my artifacts need to stay readable in dark mode. Does Claude Code have anything built in for that?**

It does: the bundled skill `/artifact-diagramming`. A bundled skill is a prompt included with Claude Code and handed to Claude, and this one loads diagramming guidance for Claude to follow in artifacts. The guidance covers when a diagram helps, what to draw, and how to write inline SVG that remains legible in both light and dark themes.

Check two things if the skill is missing. It requires Claude Code v2.1.221 or later, and it is offered in some sessions that have artifacts, not all of them.